Suppose a Claude Managed Agents memory store, the public-beta set of text files that persists between sessions, holds both `/notes/a.md` and `/notes_backup/old.md`, and only the notes directory is wanted. Filtering on `"/notes/"`, trailing slash included, selects the first file and not the second. That filter goes in the `path_prefix` argument of the Python SDK call, as in `client.beta.memory_stores.memories.list(store.id, path_prefix="/notes/")`.